**Which plugin requests a retry loop may resend**

An upload needs care before a second attempt, because the first may already have been stored even though no success came back. By contrast, a client of the Plugins API (Claude Enterprise only) can safely repeat reads, validations, served-version changes, and requests that set an installation setting or a marketplace default. This distinction applies after a lost response, a `500`, or a `503`. For the repeatable requests, use backoff and pick your own retry cap when the status is `503`, which is usually temporary.